Does adjusting how many tokens Claude spends on a Messages API response fall within zero data retention and HIPAA eligibility? It is eligible for both. The zero data retention side carries one exception, which is that Covered Models are subject to restrictions. The endpoint these statuses apply to is `/v1/messages` when used with `effort`, meaning a request that sets the effort parameter through `output_config.effort`.